**Setting `user_profile_id` when both a person and their organization have profiles (Python SDK, Linked billing beta)**

`user_profile_id` names the user profile on a Claude API request. With per-person profiles plus a linked profile for the customer's organization, its value follows the payer. Customer-paid requests send the customer's profile ID. Requests that you pay for can keep the person's own profile ID. This Python call is customer-paid and needs the beta header because it sends `billing_policy`:

```python
import anthropic

client = anthropic.Anthropic()

message = client.beta.messages.create(
    model="claude-opus-5-6",
    max_tokens=1024,
    messages=[{"role": "user", "content": "Hello, Claude"}],
    betas=["user-profiles-billing-2026-10-01"],
    user_profile_id="uprof_01HV9Z",  # the customer's profile
    billing_policy={"type": "billing_policy", "bill_to": "user_profile"},
)
```